**Response fields of Validate External Key**

The Claude API's Validate External Key endpoint, which tests an external key config with an encrypt/decrypt roundtrip against the customer's KMS (key management service) key, returns an object with three fields. `type` is always `"external_key_validation"`. `status` is `"failure"` or `"success"`. `error` is a string error message when `status` is `failure`, and it is null otherwise.

```json
{
  "error": "error",
  "status": "failure",
  "type": "external_key_validation"
}
```